At a mobile game studio, a chat bot runs package tests on background threads. Its developer has scattered shutdown code across several error handlers, and some exits still leave tests running.

Anthropic's Python tutorial for async tools on the Claude Messages API puts all shutdown work in one function under `finally`, so it runs however the loop ends:

```python
def end_running_calls() -> None:
    unsent = take_finished(0)
    stopped_text = (
        "This tool call was stopped before it finished. Its outcome is unknown."
    )
    for tool_use_id in running:
        unsent.append(
            {
                "type": "tool_result",
                "tool_use_id": tool_use_id,
                "content": f"{packages[tool_use_id]}: {stopped_text}",
                "status": "failed",
            }
        )
    running.clear()
    packages.clear()
    stop.set()
    executor.shutdown(wait=False, cancel_futures=True)
    if unsent:
        add_results(unsent)


try:
    run_loop()
finally:
    end_running_calls()
```

The helper names belong to the program, not the SDK. `take_finished(0)` collects finished results that were never sent. Each call left in `running` gets a failed result, and both `running` and `packages` (package names by call ID) are cleared. `stop.set()` and the executor shutdown halt the work, and `add_results` stores everything in `messages`. No request is sent.